An account executive has an idea for engaging prospects differently but knows it would never rank high enough for the IT team to build. A comparable project at World Wide Technology (WWT) appears in Anthropic's case study: a new pre-sales application that business users built mostly themselves with Claude. At the time of the case study, WWT was taking it through security review so it could reach sellers across the company. Chad Bockert, SVP of WWT's AI Transformation Office, saw it as a growth story more than an efficiency one. His reasons were that it gives sellers a different way to show up with their customers, and that it is the kind of project that "would have never made a priority list."